A value like `"12050.5"` is valid for a member's spend so far in the current period, because metered usage is not rounded to whole cents. In the Claude API's beta Approve Spend Limit Increase Request response, that figure is `period_to_date_spend`; a `"0"` there can mean the reading is temporarily unavailable. It sits beside `actor`, `amount`, `auto_raise`, `currency`, `period`, `scope`, `source` and `spend_limit_id` in the member's effective-limit row, the nullable object named `spend_summary`.